The `regulatory-legal` cold-start-interview skill, in Anthropic's `claude-for-legal` repository, separates quick tap-through questions from those that need more. For the second kind, Claude is told to say plainly, "This one needs a typed answer — I'll wait," and to hold the next question until the user responds. For uploads or path pointers (a policy folder, an existing watchlist, feed URLs), the user may paste the contents, share a file path, or say "skip for now." A skipped item is flagged as a gap in the configuration so it can be filled later.